A tutoring app on the Claude API runs long conversations and expects to reuse the unchanged start of each one, but no request ever gets that reuse. The code forces a tool on some turns and raises reasoning depth for harder questions.

These per-turn changes are the likely reason that every request is a prompt cache miss. Three things can cause misses when they vary between requests: `tool_choice`, the thinking configuration, and `output_config.effort`.

For `tool_choice` there are two options. Keep it stable, or place the `cache_control` breakpoint, the marker used for caching, before the point where the variation occurs. The thinking configuration and the effort level should be held constant for the life of a cached conversation. The tutoring app would therefore choose both when a session starts and leave them unchanged for easy and hard questions alike.